**Q: I know roughly what went wrong with our counterparty, but I haven't pulled the statutes yet. Can I still get through the facts and legal basis parts of `/demand-intake`?**

You can, because placeholders for statutes or rules are acceptable. The demand-intake skill in Anthropic's litigation-legal plugin (claude-for-legal repository) notes that the draft will flag `[CITE:___]` anyway. For legal basis it also asks for specific contract provisions, if applicable, and the governing law. On the facts, it asks what happened and when, since dates matter for statutes of limitations and notice periods, and it asks what evidence is available. It also invites you to share the underlying contract, correspondence or evidence, saying the draft will be "materially sharper" and that file paths work.